A QA analyst has Claude work through a sluggish staging website in her browser. Some calls ran a little over a minute and were reported as timed out, so she took to splitting her requests into smaller pieces.

She is using Claude in Chrome with Claude Code, and the call involved is `browser_batch`. Claude Code 2.1.290, released on October 5, 2026, raised the time that a `browser_batch` call gets before it is reported as timed out from 60 seconds to 90 seconds. A call that needs 75 seconds exceeded the old allowance and fits within the new one. A call that runs beyond 90 seconds is still reported as timed out.

She can confirm her version with `claude --version`. The same release changed how Claude in Chrome is turned on: a project's settings files no longer could, so she uses `--chrome`, `/chrome` or her user settings.